`organization_uuid` and `workspace_uuid` identify the organization and workspace behind the message in a Transcript, the readable JSON copy kept for a Safety Case in Enterprise Frontier Safeguards (beta). `workspace_uuid` holds the workspace's UUID instead of its `wrkspc_` ID, and it is `null` if the message names no workspace. The `metadata` that you sent appears inside `request` and holds `user_id`. The remaining descriptive fields are `id` (the message ID), `request_time`, `source`, and `schema_version`.